`message.content()` in the Anthropic Java SDK gives the content blocks of a `Message`, the response object returned by `client.messages().create(params)`. To print the reply, loop over the blocks with `forEach`, call `text()` on each, and use `ifPresent` so that only text blocks are handled. A text block's own `text()` method supplies the string:

```java
message.content().forEach(contentBlock ->
    contentBlock.text().ifPresent(textBlock -> IO.println(textBlock.text())));
```

On a JDK earlier than 25, use `System.out.println(...)` in place of `IO.println(...)`.